While helping draft a drug trial's protocol, a research nurse considers listing a volunteer's pregnancy among the side effects to be logged. He isn't sure that is the right category.

The clinical protocol template shipped with the clinical-trial-protocol skill in Anthropic's anthropics/healthcare repository treats it separately. Section 8.3.9, Reporting of Pregnancy, says: "Pregnancy is not an adverse event, but some studies will require unique considerations if pregnancy was to occur during the study." The nurse therefore leaves pregnancy out of the adverse event category and addresses it under its own heading, where the study's pregnancy-related policy and procedure are stated. The section is conditional. Writers include content if it is applicable to their trial, and otherwise they note it as not applicable. Because the template asks for every section to be kept in order, the heading stays in the protocol either way.